Switching from the Claude API to Microsoft Foundry does not move a developer out of beta when the goal is connecting the Messages API directly to remote Model Context Protocol (MCP) servers. The same is true on Claude Platform on AWS and on Claude Models on Google Cloud (Anthropic managed). These four platforms offer the feature, each with beta status, under the name MCP connector.